**Q: I heard Datadog built its agents on Claude Managed Agents and uses WAG to log them in to its own MCP server. Is that accurate?**

That's accurate. Datadog's agents are built on Claude Managed Agents, and they use Workload Authorization Grant (WAG) to sign in to Datadog's MCP server and complete tasks for users. Datadog therefore appears on both sides of the exchange: its MCP server supports WAG, and its agents use WAG to get in. WAG is an open standard built on OAuth, co-authored by Anthropic, that gives each agent its own short-lived credential from its platform so that requests are tied to a specific agent.